**Q: I'm new to Anthropic's Claude for Financial Advisors plugin and came across a file called ask-caisey.md. What is it for?**

A: Claude for Financial Advisors is a plugin from Anthropic, published in the GitHub repository anthropics/claude-for-financial-advisors. The file sits at `providers/cais/ask-caisey.md` and sets the rules for a read of CAIS. In such a read, Claude puts a question to CAISey, which is CAIS's assistant, through CAIS's `ask_caisey` tool. The question can concern a client's alternative investments or a fund. The repository describes the plugin as a reference implementation that is not actively maintained or monitored, provided as is and without warranty.